While tuning a prompt that cleans up street names, a mapping company's engineer submitted dozens of trial jobs to Claude's Message Batches API, the Claude API feature for processing large sets of messages asynchronously. He keeps a text file of "ignore these" job IDs so that his reporting script skips the experiments.

He does not have to work around the leftovers. On December 19, 2024, Anthropic added support for a delete endpoint in the Message Batches API, two days after that API became available without a beta header on December 17, 2024.

The cleanup is to save any trial results worth keeping, call the delete endpoint for each unwanted batch, and drop the ignore list. Batch tooling written before December 19, 2024 predates the endpoint, so an older wrapper may need a delete step added.